The microsoft-ads-ad-copy skill, one of the skills in Automations.app's Microsoft Ads Optimizer plugin for Claude, has two jobs. It drafts headlines and descriptions for Bing Search responsive ads, and it reviews landing pages on three points: message match, mobile usability and conversion clarity.